**Do I have to give every enum option a display label in MCP elicitation?**

Not under the design of SEP-1330, the Model Context Protocol (MCP) proposal created on 2025-08-11. It distinguished untitled enums from titled enums, and the choice depends on how your values read. If they are human readable and fine to show as they are, such as "Red" and "Green", an untitled enum is enough and no per-value title is needed. If they are poorly suited to display, such as "#FF0000" and "#00FF00", a titled enum lets you attach a title to each value. Because SEP-1330 does not reflect protocol changes made after it became Final, check the current MCP specification before implementing.